**`aqua-deploy`: AQUA stage 2**

`aqua-deploy` covers containerization and deployment setup, which is stage 2 of the AQUA workflow in the Aqua plugin for Claude. It makes decisions on whether the app runs in Docker, on where the app will be hosted and on how it will be hosted. Beyond deciding, it also collects access to the hosting accounts. AQUA stands for AI-powered Quality & Unified Application Engineering.